Four boxes about the identity provider are staring at Marcus, a consultant setting up Claude Desktop for a property management client that uses Microsoft Entra ID. He has two IDs from the client's Entra administrator and is tempted to invent a port number for the last box.

Marcus is in **Developer > Configure Third-Party Inference…**, with **Inference provider** set to **Gateway** and **Credential kind** set to **Interactive sign-in**. For gateway single sign-on with Entra ID, the **Gateway SSO IdP (OIDC)** fields take these values:

- **Client ID**: the Application (client) ID
- **Issuer URL**: `https://login.microsoftonline.com/YOUR_TENANT_ID/v2.0`, with the Directory (tenant) ID filled in
- **Scopes**: empty, for the default
- **Redirect port**: empty, as the app picks a free port at sign-in

Okta differs, because it needs the registered port in **Redirect port**. When Marcus clicks **Test connection**, the app can open his browser for the sign-in.